Shutting an API key off permanently through the Claude API's beta organization API takes a POST request to `/v1/organizations/api_keys/{api_key_id}/revoke`. The action is irreversible. For a key that may be needed again, the API offers Disable API Key, which keeps a key off only until it is enabled again. The permanent, one-way operation is the Revoke API Key endpoint.